**An effort change that broke when a note was added**

For weeks, a marathon training planner adjusted Claude's effort level right after Claude's replies with no errors. Then the developer placed a second system message beside that one, saying the race date had moved, and requests began returning 400.

In the Claude Messages API, a `role: "system"` message with empty `content` that sets only `output_config.effort` (per-message effort, in beta) may follow any turn, provided it goes after everything already sent. However, consecutive `system` messages are judged as a group. Next to a message with content, the effort-only message must obey the content rule: follow a `user` turn or an `assistant` turn ending in a server tool result, then end `messages` or precede an `assistant` turn.

The planner has two fixes. It can put both messages after the runner's next `user` turn, or leave the effort-only message where it was and send the race-date note alone after that `user` turn.